**The chief of staff agent notebook**

"The chief of staff agent" is a Claude Cookbook notebook published on September 12, 2025. It builds a multi-agent system in Python with the `claude_agent_sdk` package, which its text calls the "Claude Code SDK". Beginning with script execution through the Bash tool, it adds persistent memory with CLAUDE.md (a file of instructions and context in the project directory), custom output styles, plan mode, slash commands, hooks and subagents. The features are introduced one at a time and then combined in a final demo.